Every visitor to a site could read a Claude API credential that ships in the page's code. Keeping it away from them means splitting the work: the front end talks to a server you run, and that server holds the credential and calls Claude. Calling the Claude API from your own back end in this way is the pattern for browser-based applications.